**Q: After `data-consolidate` cleans up part numbers, how do my supervisors know they can still search by the number our MES prints?**

The data quality report shows them. This Claude for Manufacturing skill keeps original spellings in `_verbatim` columns, and the report demonstrates that those columns answer a search by the spelling a source prints. It includes one lookup each for a format-drift, a revision-suffix and a case-and-whitespace spelling, each finding its source row. The exception is a run in which only one system was read, where no second spelling exists. Claude is then told to write "not applicable: single-source run" for the lookups and for mismatch classes 2 to 5 rather than invent an example.